A thumbs-up reaction, written as the object `{ type: 'reaction', emoji: '👍' }` and turned into a JSON string, is the sample data that the Zoom plugin's guide transmits to demonstrate one feature of the Zoom Video SDK for Web. That feature is the command channel, and the string travels through the `send()` method of the command client, which comes from `client.getCommandClient()`.

```javascript
await commandClient.send(JSON.stringify({ type: 'reaction', emoji: '👍' }));
```